Twelve qualifications sit on Elena's draft ad for a bookkeeper at her catering business, and she can't tell which ones are true must-haves. The Job Post Structure Guide, part of the job-post-builder skill in Anthropic's Small Business plugin, splits the What We're Looking For section into two lists: Required and Preferred (nice to have).

Required should stay tight, because each line is a filter. The guide gives a test to apply to every item: "Would we reject a strong candidate who didn't have this?" If the answer is no, the item moves to Preferred. That second list holds things that would make a candidate exceptional but aren't dealbreakers. Elena can run all twelve qualifications through the question, keep under Required only those whose absence would really end a candidacy, and shift the rest.